Diego, a freelance developer, has the testing page for his Python MCP (Model Context Protocol) server open in his browser. His server shows up on a card, but its status reads "Disconnected", and he starts combing through his code for a mistake.

The status alone doesn't point to a bug, because he has skipped the first step. In version 2 of the MCP Inspector, the browser-based debugging tool included with the Python MCP SDK, the server's card carries a switch. Turning that switch on starts the server and connects the inspector to it. Diego flips it and watches the status change from "Disconnected" to "Connected". This comes before any testing. Version 1 of the inspector looks different, so pictures or videos of that version won't match his screen.